The discover-brand skill in the Brand Voice plugin tells Claude to confirm scope with the user before launching discovery. Three things are confirmed: which platforms to search (the default is all connected), whether to include conversation transcripts from Gong and Granola or just documents, and any known locations to prioritize. The skill says to keep this brief: "one question, not a questionnaire."